**Q: Drawing our architecture diagram for Claude Platform OAuth. Does the box labeled "identity provider" go on Anthropic's side or ours?**

Put it on your side. Within Claude Platform OAuth, a Beta Service, the identity provider is a service in your own infrastructure, and it is never Anthropic. It does two things that deserve arrows on the diagram. First, it signs short-lived JWTs for your back end, such as the client assertion your back end sends to `auth.claude.com` to authenticate your OAuth app. Second, it publishes its public keys as a JSON Web Key Set (JWKS). Your organization registers the provider with Workload Identity Federation in the Claude Console so that Anthropic accepts JWTs signed with your keys.